**The upload response's `id`, used as `file_id`**

Each upload to the Claude Files API returns a file object whose `id` identifies the stored file. A Messages API request refers to that file by placing the same value in the `file_id` field of a content block, so the file's content isn't sent again. In this Python SDK example, `client` is an `anthropic.Anthropic()` instance:

```python
uploaded = client.files.upload(
    file=("document.pdf", open("/path/to/document.pdf", "rb"), "application/pdf"),
)
file_id = uploaded.id

response = client.messages.create(
    model="claude-opus-5-6",
    max_tokens=1024,
    messages=[
        {
            "role": "user",
            "content": [
                {"type": "text", "text": "Please summarize this document for me."},
                {"type": "document", "source": {"type": "file", "file_id": file_id}},
            ],
        }
    ],
)
```

Never accept `file_id` values from end users or other untrusted sources, because uploaded files are accessible to the whole workspace.